Asking the Compliance API for the security posture of an organization that cannot provide it still spends rate budget. If the feature is unavailable to that organization, if its Security posture page is switched off, or if the organization is one the endpoint does not serve, the call is charged to two limits: the shared one for the parent organization and the lower, endpoint-specific one. The response in each of these situations is the Security posture 404.